**Worked example: a shell-injection warning from the Security Guidance plugin**

Suppose a developer has installed Security Guidance, a security review plugin from the Claude plugin marketplace, and asks Claude to add code that runs a shell command. The steps below follow the behavior that the plugin's marketplace listing describes.

1. **Claude attempts an edit.** The proposed change contains this call:

```
child_process.exec()
```

2. **The hook intercepts it.** Security Guidance includes a security reminder hook that intercepts Claude's Write, Edit, and MultiEdit operations. It scans the code for dangerous patterns before the changes are applied. The developer typed no command to start this scan, because the plugin runs automatically as a pre-tool hook, a check that fires ahead of the tool's action.

3. **A warning appears.** Since the code contains a potentially unsafe pattern, the developer sees a warning before the edit proceeds. The warning carries specific remediation advice. For this pattern, the listing's example is a suggestion to prevent shell injection by using a different function:

```
execFileNoThrow()
```

The suggestion is to use `execFileNoThrow()` instead of `child_process.exec()`.

4. **The pattern comes up again.** Later in the same session, Claude attempts another edit that would raise the same warning. The developer does not see it a second time. Security Guidance warnings are session-scoped, so each one is shown only once per session, and the absence of a repeated warning does not indicate that the later code is free of the pattern.